To avoid hitting API limits while running Claude in GitHub workflows, keep track of how many tokens Claude is using. That recommendation sits alongside five others on permissions, secrets, tool access, branch testing and change review. Its wording is "Monitor Claude's token usage to avoid hitting API limits", and it is found in the best practices of the FAQ for the Claude Code GitHub Action (anthropics/claude-code-action).